Zero Data Retention status for async tools is recorded in the feature eligibility table on the API and data retention docs page. Async tools are the Claude Messages API feature in which an application answers a slow custom tool call with a `tool_result` whose `status` is `"running"` and sends the final result when it's ready. Look the feature up in that table to learn where it stands. HIPAA readiness is a separate matter with a fixed answer: an organization that has it enabled can't use async tools.